`/litigation-legal:customize` is a skill in the litigation-legal plugin of Anthropic's claude-for-legal GitHub repository. It offers guided customization of a user's litigation practice profile, the saved description of their practice that the plugin's cold-start interview (its initial setup) produces. With it, a user changes one thing without going through that whole interview again and without editing YAML by hand. The skill's description names the phrases it is for: "change my [thing]", "update my profile", "edit my config" and "customize". Its argument hint reads:

```
argument-hint: "[section name, or describe what you want to change]"
```